If a self-hosted Claude Managed Agents (beta) session goes `idle` with the stop reason `requires_action` soon after a worker claimed it, and no error event appears, suspect that a memory store could not be mounted. In that situation the worker has failed the work item and written the reason only to its own log. Watching the session for an error event will not reveal a mount failure; read the log on the worker host instead.